Support policies and brand guardrails can supply the content for one part of a customer support prompt on the Claude API: the dos and don'ts for how Claude should interact with the customer. Anthropic recommends including any important instructions of this kind, and says they might draw on those two kinds of material. The Python Acme Insurance example keeps its five rules in a string called `ADDITIONAL_GUARDRAILS`.